# How the Zoom Video SDK React Native Wrapper Is Organized

The Zoom plugin is a partner-built Claude plugin in Anthropic's knowledge-work-plugins repository on GitHub, made for planning, building and debugging Zoom integrations. Among its reference files is a short architecture guide for the React Native wrapper of the Zoom Video SDK. That guide describes the wrapper as a provider/context design combined with helper objects.

Two names anchor the design. `ZoomVideoSdkProvider` is the provider, and its job is to bootstrap the SDK lifecycle. `useZoom()`, or the handler, is what exposes the helper modules to application code. The helper modules are the objects whose APIs an app calls.

The guide says the helpers include twelve areas:

- session
- user
- audio
- video
- share
- chat
- recording
- transcription
- phone
- CRC
- annotation
- subsession

Because the guide introduces these with the word "include," it does not present the twelve as a complete list.

State updates form the remaining part of the structure, and they are event-driven. The plugin's guide credits two pieces working together for them: `useSdkEventListener` and `EventType`.

Taken together, the guide's structure assigns a distinct role to each element. The provider starts the SDK lifecycle, `useZoom()` or the handler gives access to helpers ranging from audio to subsession, and the pairing of `useSdkEventListener` with `EventType` powers the updates that follow from SDK events.